Two kinds of content can appear between Claude's tool calls on the Messages API, and a response may hold either one or the two together. One kind tells the viewer what Claude found and what comes next; these are progress updates, shown with the beta value `thinking.display: "updates"`. The other kind is Claude's reasoning at that point in the task, and its name is interleaved thinking.